A pet-boarding service's Go assistant should offer a "cancel reservation" function only after the customer has picked a booking, and withdraw it afterward. The current workaround ends the run and builds a fresh one with a different tool list.

The tool runner, the beta Claude API SDK helper that loops through tool calls, can change its tools mid-loop. In Go and C# the helpers are `AddTools()` and `RemoveTools()`. TypeScript and PHP use `addTools()` and `removeTools()`, Java uses the singular `addTool()` and `removeTool()`, and the snake-case forms are `add_tools()` and `remove_tools()`.

Three conditions apply. The model must support mid-conversation system messages and tool changes, the runner must be created with the `inline-tools-2026-09-15` beta, and the platform must accept that beta.